**Fields of `load_test_mode`**

The Claude apps gateway's `load_test_mode` block (Claude Code v2.1.282 or later on the gateway server) returns canned replies instead of calling a provider, so it is never for a gateway developers use. It has three fields:

- `enabled` is required, and the gateway refuses to start without it. `false` keeps your numbers in the file with the mode off.
- `reply_tokens` is roughly the tokens per reply, a whole number from 1 to 100000, default `750`.
- `reply_seconds` is the streaming duration, 0 to 600, default `9.5`. `0` sends everything at once, as replies to non-streaming requests always do.

```yaml
load_test_mode:
  enabled: true
  reply_tokens: 750
  reply_seconds: 9.5
```